**Q: I've integrated plenty of REST APIs, but I can't find where the registrant ID goes when approving someone for a Zoom meeting. What's the shape of that request?**

A: The ID goes in the body. The Meeting Automation guide in the Zoom plugin, part of Anthropic's knowledge-work-plugins repository, changes a registrant's status with `PUT https://api.zoom.us/v2/meetings/{meetingId}/registrants/status`. The body has an `action`, which is `approve`, `deny` or `cancel`, and a `registrants` array of objects such as `{ id: registrantId }`. These action words differ from the status values used when listing registrants, which are `pending`, `approved` and `denied`.

```javascript
async function updateRegistrantStatus(meetingId, registrantId, action) {
  // action: 'approve', 'deny', 'cancel'
  await axios.put(
    `https://api.zoom.us/v2/meetings/${meetingId}/registrants/status`,
    {
      action: action,
      registrants: [{ id: registrantId }]
    },
    { headers: { 'Authorization': `Bearer ${accessToken}` }}
  );
}
```